A new Shopify merchant may need help getting from store setup through SEO optimization to a first sale, while another merchant may want analytics drawn from multiple data sources without writing in ShopifyQL, Shopify's query language. Anthropic's case study on Shopify describes one assistant that covers both needs, guiding beginners and turning plain-language questions into complex ShopifyQL queries. That assistant, which used Claude Sonnet 4.5 when the case study was written, is Sidekick.